**Undoing a cleared conversation in the Claude desktop app**

The Claude desktop app lets a user undo clearing a coding conversation. If the conversation was cleared by mistake, the undo brings it back, and it works even when the app has been restarted in the meantime. Anthropic shipped this in the week of December 7–11, 2026, and listed it among the developer changes in its changelog post of December 12, 2026.